**The MCP Skills extension and file digests**

The Skills extension of the Model Context Protocol (MCP) describes how a server lists the files of a skill. For an MCP skill, meaning a skill that Claude Code gets from an MCP server, the server should enumerate all of the skill's files and give each one's SHA-256 digest. This file listing is among the requirements to check before serving a skill. The extension's overview is at `https://modelcontextprotocol.io/extensions/skills/overview`.